Farida runs online language classes and has hired a developer to build a Windows app that plays recorded pronunciation clips into each lesson, as if someone were speaking into a microphone. The developer asks which example covers sending sound that does not come from real hardware.

Among the Zoom Video SDK Windows samples, the match is VSDK_sendRawAudio, which sends custom audio as a virtual microphone. The samples guide in the Zoom plugin for Claude lists it as the fifth and last step of its learning path, under audio injection.

The sample implements the `IZoomVideoSDKVirtualAudioMic` interface. It takes PCM samples as input and delivers them as a virtual mic, so the clips are sent as PCM audio. Besides PCM sending, it demonstrates sample rate matching. The video counterpart is VSDK_sendRawVideo, which acts as a virtual camera.